Warming a prompt cache in the background while a user types means running a Claude API request concurrently with other work. In Python, the Claude Cookbook's speculative prompt caching notebook from May 15, 2025 does this with `asyncio` and the asynchronous client of the Anthropic SDK, `AsyncAnthropic`. Requests go to the model `claude-sonnet-5-5`. Setup takes two packages, installed through `%pip install anthropic httpx`, with `httpx` used to download the context files.

```python
import asyncio
from anthropic import AsyncAnthropic

MODEL = "claude-sonnet-5-5"
client = AsyncAnthropic()
```